Workspace references in the Claude Platform pages on Enterprise Frontier Safeguards (EFS) translate in two ways for a platform, meaning a company that serves Claude to its own end customers, on Amazon Bedrock:

| Claude Platform wording | What the platform does on Bedrock |
| --- | --- |
| A workspace with EFS on | Uses that end customer's Bedrock project |
| A workspace without EFS | Sends the requests with no project named |

Every end customer who uses EFS has their own project in the platform's AWS account, while end customers without EFS don't need one.